# Troubleshooting: checking the Claude Opus 5.5 model ID after a platform change

**Situation.** An application that calls Claude Opus 5.5 through the Claude API has been moved to another platform, and the developer needs to confirm that the configured model ID still names the model there.

**First check: is the target Amazon Bedrock?** Bedrock is where the ID differs, and it has two forms:

- Amazon Bedrock: `anthropic.claude-opus-5-5`
- Amazon Bedrock (bedrock-runtime): `global.anthropic.claude-opus-5-5`

The bedrock-runtime form adds `global.` in front of the other one. The unprefixed Claude API string is not the listed ID for either.

**Second check: every other platform.** Five platforms share the plain ID `claude-opus-5-5`:

- Claude API
- Microsoft Foundry
- Claude Platform on AWS
- Claude Models on Google Cloud (Google managed)
- Claude Models on Google Cloud (Anthropic managed)

Claude Platform on AWS deserves a second look. Its name mentions AWS, yet it takes `claude-opus-5-5` without the `anthropic.` prefix that Amazon Bedrock uses. On Google Cloud, the ID is identical whether Google or Anthropic manages the offering.

**Third check: don't mistake "legacy" for "gone".** Claude Opus 5.5, released September 22, 2026, carries the status "Active (legacy)". It remains available, so the legacy label alone does not make its ID invalid. The label does signal that Claude Opus 5.6 is now the current Opus model and the one to consider migrating to.

**Fourth check: hard-coded limits.** If the application stores the model's limits next to its ID, those values need not be copied by hand. The Models API lets code query the limits and capabilities of Claude Opus 5.5 programmatically.